A retail analyst's Claude Code plugin needs three things at once: a small database on her machine, a hosted cloud service, and a company backend that wants a token. She asks whether that means three plugins. One MCP (Model Context Protocol) configuration can combine servers of different types, as this example from the plugin-dev toolkit (anthropics/claude-plugins-official) shows:

```json
{
  "local-db": {
    "command": "node",
    "args": ["${CLAUDE_PLUGIN_ROOT}/servers/local-db.js", "--db-path", "${CLAUDE_PLUGIN_DATA}/data.db"]
  },
  "cloud-api": {
    "type": "sse",
    "url": "https://mcp.example.com/sse"
  },
  "internal-service": {
    "type": "http",
    "url": "https://api.example.com/mcp",
    "headers": {
      "Authorization": "Bearer ${API_TOKEN}"
    }
  }
}
```

The first entry is a stdio server, a local process run with `node` from `${CLAUDE_PLUGIN_ROOT}` that keeps its database under `${CLAUDE_PLUGIN_DATA}`. The second uses SSE (Server-Sent Events), and the third uses HTTP with a bearer token header. The URLs are examples.